**Q: For a webinar, success is just registrations and how many showed up, right? Measurement ends when the session ends?**

Those are two of five, and measurement continues afterward. For an event or webinar campaign, the campaign-plan skill in Anthropic's marketing plugin lists registrations, which show the interest generated, and attendance rate, which is the conversion from registration. It also lists engagement during the event, meaning questions, polls and chat activity. The last two metrics concern what follows the event. Post-event conversions are the leads or pipeline that come from attendees, and content repurposing reach is the downstream audience gained from recordings.